**Should I send a user-profiles beta when I check a customer's ZDR status?**

*Question:* Our client code attaches a beta starting with `user-profiles-` to every user profile call on the Claude API. I assumed it was required. Now I'm checking whether Anthropic approved a customer's zero data retention application, and the status is absent.

*Answer:* Drop that beta from the check. When you retrieve an end customer's user profile to read their zero data retention (ZDR) approval, don't send any beta whose name begins with `user-profiles-`. Some of those betas omit the status from the response. Retrieve the profile by its ID without one, then read `programs.efs.features.data_retention_exemption.status`. If the status is still missing or isn't `active`, keep that end customer's requests in your workspace with 30-day retention.